An HTTP 500 reading "Token exchange failed" is what a user gets in the Zoom plugin's OAuth example when trading the authorization code for tokens throws an error. When the trade works, the app takes the access token and refresh token out of `response.data` and saves them, encrypted, for that individual user. Both outcomes belong to the Express `/callback` handler for Zoom User Authorization OAuth.

```javascript
// on success
const { access_token, refresh_token } = response.data;
await saveUserTokens(req.session.userId, {
  access_token,
  refresh_token
});

// in the catch block
res.status(500).send('Token exchange failed');
```